A consultancy's transcript archive already collects Claude sessions from staff laptops. Then a manager points out gaps: a task she began from her phone is missing, and so is work the team started in Slack.

Those are remote sessions, and the Compliance API serves them to Claude Enterprise organizations through its remote session endpoints. They return transcripts of Cowork sessions started on claude.ai web or mobile and of Claude Tag sessions started in Slack. Sessions in the new projects experience count as remote too, wherever they run.

Remote sessions run in the cloud in Anthropic-managed environments. Claude Tag sessions can also run on a self-hosted runner pool, and they still belong to the remote endpoints.

The archive's developer adds a second collector for those endpoints, using a Compliance Access Key with the relevant scope, and allows for their second request budget on top of the shared rate limit.